`mcp_server_deleted` is a compliance activity type returned by GET `/v1/compliance/activities` in the Claude Compliance API, and its object name is `McpServerDeleted`. The activity records that an MCP server was removed from the organization. It identifies the removed server with two string fields, `mcp_server_id` and `mcp_server_name`.